A platform administrator set an environment variable that controls the compaction window on his team's machines. One developer also put a window size in a single helper's definition file, and the two of them disagree about which number Claude Code obeys.

When `CLAUDE_CODE_AUTO_COMPACT_WINDOW` is set and a subagent's frontmatter also has `autoCompactWindow`, the Claude Code subagent uses the lowest of three numbers: its `autoCompactWindow` value, the model's context window, and the window the variable sets. With `autoCompactWindow: 200000`, the subagent uses 200,000 tokens only if neither of the other two numbers is lower.

The version matters in this dispute. The `autoCompactWindow` field requires Claude Code v2.1.296 or later, and before v2.1.312 it had no effect while the variable set the window. A developer on one of those earlier versions needs v2.1.312 or later for the field to count alongside the variable.